Two finance managers compare notes at a conference. One says her university press pays a steady amount per person for Claude each month, with everyday use covered. The other says his company pays per person and then again for everything consumed. Each suspects the other has misread a contract.

Both descriptions are correct, because they are two Claude Enterprise billing models. The press is on a legacy seat-based plan with Standard and Premium seats, which charges a flat monthly fee per seat that includes a usage allowance. The company is on usage-based billing, where the seat fee covers platform access only and usage is charged separately at standard API rates. Seat-based plans are closed to new contracts, and the press will transition to the usage-based single Enterprise seat at its next contract renewal.